**Q: My repo sits in my Ubuntu WSL filesystem. Working on those files from the Windows side is sluggish, and file changes don't seem to get noticed. What's the right setup in Claude Code Desktop?**

Run a WSL session. In Claude Code Desktop on Windows, that means a Code tab session that executes inside your WSL 2 distribution, and it's the right choice whenever the repository lives in the distribution's filesystem. Your symptoms have a common cause: reaching those files from Windows goes through a network filesystem, which is slow and breaks file watching. A session running inside the distribution avoids both problems. You need WSL 2 rather than WSL 1, plus `git` installed in the distribution.